Someone who wants clauses extracted in Luminance or Kira still needs a human, or the tool's own interface, to run the extraction. What can be delegated within the corporate-legal plugin of Anthropic's claude-for-legal repository is the work on either side of that run, namely the handoff to the tool and the quality check of its results. The skill that manages those two parts, without operating either tool, is `ai-tool-handoff`.